The Haiku coding block substitutes for Anthropic's standard timing and advice blocks and is not appended to them. It is a system prompt for the Claude API's beta advisor tool, used when a Haiku executor such as Claude Haiku 4.5 runs predominantly coding or write tasks and consults a stronger advisor model. The block includes its own guidance on when to call and on how to treat the advice. It then closes with an instruction to consult on design, architecture, and risk questions, followed by a Hard rule requiring a call before the first state-changing action.